Factory office laptops sit behind a strict outbound firewall, and network engineer Luis must write the allow rules before Claude starts reading mail and files for the planning team.

The local Microsoft 365 connector in Claude Desktop on 3P calls Microsoft directly from each device. In addition to Claude Desktop's base egress hosts, devices therefore need outbound HTTPS access to:

- `login.microsoftonline.com` for Microsoft Entra sign-in
- `graph.microsoft.com` for Microsoft Graph data APIs
- the tenant's SharePoint and OneDrive hosts for file downloads
- `*.svc.ms` for PDF versions of Office documents, such as Word and PowerPoint files

GCC High and DoD deployments replace the first two with `login.microsoftonline.us` and `graph.microsoft.us` (`dod-graph.microsoft.us` for `us-gov-dod`), matching the `azureCloud` setting. No Anthropic host is needed for the Microsoft 365 data.